An engineer at a sports equipment maker reuses an AWS account from an abandoned pilot for a warranty-claims assistant. Activating his Amazon S3 bucket through the Claude Admin API returns one failed check: `already_registered`.

For External Storage (customer-owned storage in the Enterprise Frontier Safeguards beta), this means another Anthropic organization has used part of the setup, or the bucket name is in use in a different AWS account. A deleted organization's External Storage can still count.

When another organization has used the AWS account, he can keep the account. He confirms that Anthropic's setup file was deployed for this bucket, then activates again. If the check still fails, or no other organization used the account, he registers a new bucket name with its own key and roles. Should that bucket fail identically, he tells his Anthropic account team.